# Troubleshooting: gateway spend information is missing from `/usage` in Claude Code

These entries apply to developers who use Claude Code through a Claude apps gateway with spend limits. Each display has a minimum Claude Code version on two sides, the developer's machine and the gateway server, so find both version numbers first.

**I have a cap, but `/usage` shows no Spend limit bar.**
The bar, which gives the percentage of the cap used and when it resets, needs v2.1.251 or later on your machine and v2.1.225 or later on the gateway server. The same pair of versions controls whether your status line script finds a `rate_limits.spend_limit` object in its input.

**The bar shows a percentage but no dollars.**
There are two causes to rule out:

1. One side is older than v2.1.284. Text such as "$271.40 / $500.00 spent this month" requires that version or later on both the machine and the server, and so do the amounts and the cap's period in the status line input.
2. `CLAUDE_CODE_DISABLE_NONESSENTIAL_TRAFFIC` is set and your Claude Code is older than v2.1.295. Dollar amounts arrive through their own request to the gateway, and those earlier versions omitted it when the variable was set. `/usage` and the status line then showed just the percentage and reset date. From v2.1.295, Claude Code sends the request whether or not the variable is set.

**No cap applies to me, and I want to see what I've spent.**
Look for **Spend (UTC)** in `/usage`, with an estimate like "$13.06 today · $80.76 this week · $272.06 this month". It appears only when the gateway has an `admin:` block in `gateway.yaml` and both sides run v2.1.319 or later.